One particular Messages request may deserve an upfront type check while an application's other Claude API calls keep the Anthropic Java SDK's default, where a type mismatch surfaces only when the property is accessed. Validation can be enabled for that single call by giving `create(...)` a second argument next to the `MessageCreateParams`. The argument is a `RequestOptions` object from `com.anthropic.core`, built with `responseValidation(true)`.

```java
RequestOptions options = RequestOptions.builder()
    .responseValidation(true)
    .build();

Message message = client.messages().create(params, options);
```